**Q: I'm new to the Claude Compliance API. I assumed that a GET on a chat file's ID would hand me the file itself. Isn't that how it works?**

No, that request returns metadata only. In the Claude Compliance API, this call retrieves information about a file referenced in chat messages without downloading the file's content:

```
GET /v1/compliance/apps/chats/files/{claude_file_id}
```

The response is a `FileRetrieveResponse` object, with fields such as `filename`, `mime_type`, `size_bytes` and `created_at`. To get the bytes, use the sibling endpoint, which is the same path with `/content` appended: `GET /v1/compliance/apps/chats/files/{claude_file_id}/content`.